A technical writer asks her company's help desk whether she can start a big documentation rebuild on the remote server, close her laptop and go to dinner. The task uses a tool that runs on the laptop itself.

For this task the help desk should tell her to leave the laptop on. In a Claude Desktop SSH remote session, the Claude Code engine runs on the host, but some tool calls need an answer from Claude Desktop and wait or fail during a disconnect. These include file reads, searches and edits when `allowedWorkspaceFolders` is set (unless the engine checks the path itself), tools that `builtinToolPolicy` sets to `ask` by bare name, and tools from an MCP server that runs on the device.

If a task depends on calls that wait or fail this way, the user should keep the device awake and connected.